**Three details that improve a request to Claude**

Better results come from telling Claude what you want to end up with, how it should be delivered, and what to work from. The end result might be a spreadsheet with a tab for each region or a one-page summary. Delivery might mean a slide deck, a Word document, or a Slack message. Source material can be files, links, or apps. Briefing Claude like a colleague, with outcome, format, and inputs, is how to begin in the merged Cowork and chat experience, offered in stages on Pro, Max, and Ultra, and on Team and Enterprise with Chat and Cowork unified on.